Take eight embedding values: -0.03955078, 0.006214142, -0.07446289, -0.039001465, 0.0046463013, 0.00030612946, -0.08496094, and 0.03994751. Mapping positives to 1 and everything else, zero included, to 0 produces 0, 1, 0, 0, 1, 1, 0, 1. Read as one byte whose most significant bit is on the left, that is 01001101. This procedure is Voyage AI's binary quantization, available on supported models through `output_dtype`. The `ubinary` setting returns the byte as the unsigned `uint8` integer 77, and `binary` subtracts 128 (the offset binary method) to return the signed `int8` integer -51.